**Surely stripping old thinking blocks is always cheaper? Fewer tokens, smaller bill.**

Not necessarily, because prompt caching changes the picture. Thinking block clearing is the `clear_thinking_20251015` strategy in context editing, a Claude API beta with the header `context-management-2025-06-27`. Leaving thinking blocks in context preserves the prompt cache, so requests can get cache hits and input token costs go down. Clearing them frees context window space, but it invalidates the cache at the point where the clearing takes place.

The strategy's `keep` parameter, which says how many recent assistant turns retain their thinking, is where you make this choice. Retain more when cache performance matters most, and retain less when room in the context window is the priority.